**Python datetime rejected by the local session list**

*Hey all! I format a Python `datetime` and send `2024-03-01T00:00:00` as `created_at.gte`. I figured the Claude Compliance API would just assume UTC?*

`GET /v1/compliance/apps/sessions/local`, the list of sessions that run on users' machines, makes no such assumption. It rejects a timestamp without an offset and returns a 400 `invalid_request_error` reading `created_at.gte: Input should have timezone info`.

Send Compliance API timestamps in RFC 3339 format with an explicit UTC offset. Both `2024-03-01T00:00:00Z` and `2024-03-01T00:00:00+00:00` qualify. A timezone-aware Python object gives you the second form:

```python
from datetime import datetime, timezone

start = datetime(2024, 3, 1, tzinfo=timezone.utc).isoformat()
# '2024-03-01T00:00:00+00:00'
```